While reviewing a teammate's Zoom Phone app, a senior engineer named Femi notices that a few requested permission strings stop short, with no level at the end. He wants to know whether those are typos.

It depends on the endpoint. The granular OAuth scopes reference in the Zoom plugin for Claude lists these strings, called scopes, per endpoint. Across the Dial by Name Directory, Emergency Addresses, Emergency Service Locations, External Contacts, Fax and Firmware Update Rules groups, only four endpoints list a scope without an `:admin` or `:master` suffix, and all four are Fax endpoints:

- Get extension's fax logs: `phone:read:list_fax_log`
- Download fax file: `phone:read:fax_log`
- Send fax: `phone:write:send_fax`
- Upload fax file: `phone:write:send_fax`

Every other endpoint in those six groups lists suffixed scopes only. A directory scope, for example, appears as `phone:read:directory:admin` or `phone:read:directory:master`.